Delete Environment is the operation in the Claude platform's beta Environments API that removes an environment. It is called with the DELETE method on `/v1/environments/{environment_id}`, where the path parameter holds the ID of the environment to remove. Its response is a confirmation of the deletion.

```
DELETE /v1/environments/{environment_id}
```